A platform engineer named Tomasz keeps a shared spreadsheet where teammates are supposed to note every change they make to the team's Claude Code agents. Half the edits never get written down, and last week an agent's name changed with no entry.

The Compliance API already logs these edits. In the feed at `GET /v1/compliance/activities`, the `ccr_agent_updated` activity means a Claude Code agent's configuration was updated. Its `agent_id` (for example "cagt_01HX...") says which agent, its `actor` says who, and the optional `updated_fields` array names the configuration fields that the update included, such as "display_name", "system_prompt_addendum" or "guest_policy".

```
GET /v1/compliance/activities?activity_types[]=ccr_agent_updated
```

To explain the rename, Tomasz looks for records with the right `agent_id` whose `updated_fields` contains "display_name".